Can a helper be used as a side door? The maker of a sailing weather briefing app keeps the main agent on two forecast sites and plans to give a tide helper a third site that the main agent lacks.

That plan does not work in Claude Managed Agents (beta, header `managed-agents-2026-04-01`). In a multiagent session, an agent listed in `predefined_agents` of `subagents` can narrow what `web_search` or `web_fetch` reaches but never widen it. Its `allowed_domains` is intersected with the list of the session's agent, and its `blocked_domains` only removes more hosts.

The design has to run the other way. The developer puts all three hosts in the session agent's `allowed_domains`, then gives the tide helper a smaller list containing just the tide site. In the Go and C# SDKs these fields are named `AllowedDomains` and `BlockedDomains`.